Private-offer customers and everyone else part ways at the middle step of preparing Claude Opus 5.6 on Claude Models on Google Cloud (Google managed). Both groups begin in Model Garden by consenting to the Advanced AI Safety Addendum for the project. The usual route continues on the model card with **Enable**, a set of questions, and the terms, whereas a private offer is accepted in Cloud Marketplace and the location is enabled through the `enableModel` API. Both finish with one `setPublisherModelConfig` request per location. The result is data sharing, under which Anthropic can access prompts to the model and its responses.